**Getting a regenerated signing secret for an organization webhook endpoint (Go)**

When an organization webhook endpoint needs its signing secret regenerated, the request is a POST to /v1/organizations/webhooks/{webhook_endpoint_id}/regenerate_signing_secret. Go code that uses the Anthropic Go SDK receives the response as `*anthropic.BetaOrganizationWebhookEndpointSigningSecret`. This action has a dedicated beta method, `RegenerateSigningSecret`, found on `client.Beta.Organization.Webhooks`. Pass it the context, the endpoint's ID and a params struct.

```go
var body anthropic.BetaOrganizationWebhookRegenerateSigningSecretParams
secret, err := client.Beta.Organization.Webhooks.RegenerateSigningSecret(ctx, webhookEndpointID, body)
// secret: *anthropic.BetaOrganizationWebhookEndpointSigningSecret
```